# Reference card: `cma-server-admin` key commands after a restore

Three subcommands of `cma-server-admin` bring environment keys up to date once a self-hosted Claude Managed Agents database has been restored from a backup. An environment key is what a worker uses to authenticate. Each command below pipes in `$ANTHROPIC_API_KEY` with `-key-file -`, targets the server with `-base-url`, and names one environment with `-env`. Run them from the top directory of the old release's archive, meaning the release that the backup came from.

**Where to type them.** Use a second terminal in which the client points at the server. On Docker Compose, never run `docker compose` in that terminal, since it would hand the client's variables to the server.

**`list-keys`** shows an environment's keys. Get the IDs from `ant beta:environments list` and run it for each one.

```bash
echo "$ANTHROPIC_API_KEY" | ./cma-server-admin list-keys \
  -base-url http://127.0.0.1:8400 -env env_01595EKxaaTTGwwY3kyXdtbs \
  -key-file - -all
```

**`revoke-key`** is for every key that had been revoked after the backup, because the restore made it work again. The key's ID goes in `-key-id`.

```bash
echo "$ANTHROPIC_API_KEY" | ./cma-server-admin revoke-key \
  -base-url http://127.0.0.1:8400 -env env_01595EKxaaTTGwwY3kyXdtbs \
  -key-id etok_01AbCdEfGhIjKlMnOpQrStUv -key-file -
```

**`mint-key`** issues a new key. Use it when a key that you created for your own workers is missing from the restored database, and give the new key to those workers.

```bash
echo "$ANTHROPIC_API_KEY" | ./cma-server-admin mint-key \
  -base-url http://127.0.0.1:8400 -env env_01595EKxaaTTGwwY3kyXdtbs -key-file -
```